The feedback report and spreadsheet that Claude made for Olivia, a consultant, have the right content, but they look plain for a client meeting. She is about to spend her afternoon restyling them by hand.

She can ask Claude instead. Claude responds to design language and quality cues when it creates files, applying formatting, typography and visual elements accordingly. The approach is to review the first output and then request higher quality with specific design direction. Olivia continues the same conversation:

```
Add visual polish to these files. For the document, refine with
premium typography, sophisticated color schemes, and tighter
formatting. For the spreadsheet, add charts to visualize trends,
comparison tables, and callout boxes for key insights.
```

Her request gives separate direction for each file: type and color for the document, and charts, tables and callouts for the spreadsheet.